**I've always assumed most of our MTTR is wrench time, the physical repair. Does Claude for Manufacturing's breakdown guidance agree?**

It doesn't. The evidence-sources reference for the breakdown-diagnosis skill in Anthropic's Claude for Manufacturing plugin says the opposite: "MTTR's largest component is usually not the repair." In its account, the biggest share of MTTR, the repair-time measure for a breakdown, is usually the diagnosis, meaning the work of finding out what is actually wrong. Note the word "usually"; it is a general claim about breakdowns and not a rule for every one. The reference adds that each minute spent diagnosing is a minute in which the plant is not producing.